# Retry, fix, escalate or skip: an error policy for Claude Tag channel removal

An automated job that removes Slack channels through the Claude Tag API (beta, Claude Enterprise organizations only) should sort failures by what can make the next attempt succeed. Every response in this table means that nothing was removed.

| Response | Cause | Policy |
| --- | --- | --- |
| `503` | The API couldn't read the settings that it needs to check whether Claude is on. | Retry the same request. |
| `400` with `slack_channel_enabled` | Claude is on, by the channel's own setting or an inherited one. | Fix: turn Claude off on the channel itself, not on its workspace, then retry. |
| `400`, no `error_code` | The channel has certain settings that an organization owner manages in claude.ai, such as a restricted runner pool. | Escalate: ask an owner to remove it in claude.ai. |
| `400`, no `error_code` | The target is a group direct message. | Skip it. |

The two rows without an `error_code` hold for every organization, with Claude on or off, so turning Claude off doesn't resolve them.

The `slack_channel_enabled` row has an exception. An organization with a restricted compliance configuration, such as zero data retention, can't turn Claude off through the API, and its request removes the channel even while Claude is on.

A group direct message deserves an early skip, because the "fix" step fails on it as well: sending settings in an update or a setup request returns `400`. Attaching a Claude Tag Bundle and sending a setup request for one that isn't set up return `400` too. Detaching a Bundle that a person attached is allowed, and a setup request with no settings object for one that's already set up returns `200`, as a read would.